Grok Build's cloud agents, according to the platform's Claude Marketplace listing, scale to the size of the work and plan and clear a backlog in parallel. They have virtual machines (VMs) for Mac, Windows and Linux, and the listing says that with these they can work on any app or take on any migration. Grok Build is an AI coding platform powered by Claude.